**Claude Compliance API: Microsoft 365 add-ins and Claude Science (beta)**

On Claude Enterprise, the Claude Compliance API gives access to session content from the Claude for Microsoft 365 add-ins and from Claude Science. This coverage is in beta. The add-ins covered are those for Excel, Word, PowerPoint and Outlook. The content includes prompts and responses, and from the Microsoft 365 add-ins it also includes drafted emails, formulas and document text.